**Code review: a daily total that disagrees with a range total**

The shell script under review cross-checks spend with two reads of Claude Platform's Usage and Cost Analytics API (beta). `START` and `END` both fall at 09:30 UTC.

```bash
URL="https://api.anthropic.com/v1/organizations/analytics/cost"
# Read A: whole range
A="$URL?starting_at=$START&ending_at=$END&group_by[]=model"
# Read B: daily
B="$URL?starting_at=$START&ending_at=$END&group_by[]=model&time_bucket_width=1d"
```

The script fetches each URL once and compares the sums.

**Comment 1: the reads cover different periods.** The API rounds both ends of a range down. Read A has no bucket width, so 09:30 becomes 09:00. Read B uses `1d` buckets, so 09:30 falls back to UTC midnight. Set `START` and `END` to UTC midnight, a boundary that neither read shifts.

**Comment 2: the reads have different shapes.** `time_bucket_width` has no default. Without it, read A gives one row per model for the entire range. Read B splits those totals by day, and so returns many more rows. Keep `ending_at` in read B, since a bucket width of `1m`, `1h` or `1d` is valid only alongside it.

**Comment 3: only the first page is summed.** `limit` is a count of rows and defaults to 20, which read B can easily exceed. Raise it, up to the maximum of 1,000, and still loop: while `has_more` is true, repeat the call with unchanged parameters plus `page=<next_page>`.

**Comment 4: a note for later.** If the script starts splitting `/cost` by `cost_type` or `token_type`, the additional rows are not counted against `limit`. Code must not assume that a page holds at most `limit` rows.